**Q: Can someone show me the actual JSON an MCP server sends when a tool call needs the user's GitHub username first?**

Under SEP-2322, the Model Context Protocol proposal for Multi Round-Trip Requests (created 2026-02-03), the reply to `tools/call` looks like this:

```json
{
  "jsonrpc": "2.0",
  "id": 2,
  "result": {
    "resultType": "input_required",
    "inputRequests": {
      "github_login": {
        "method": "elicitation/create",
        "params": {
          "mode": "form",
          "message": "Please provide your GitHub username",
          "requestedSchema": {
            "type": "object",
            "properties": {
              "name": {
                "type": "string"
              }
            },
            "required": ["name"]
          }
        }
      }
    },
    "requestState": "foo"
  }
}
```

The `id` matches the original call. `"input_required"` marks the request as incomplete, `github_login` is a key the server assigns to its elicitation request, and `"foo"` is state the client passes back on retry. The SEP preserves the accepted design, and the current MCP specification is authoritative.